`client.Messages.New` sends a raw-schema request for structured outputs in the Claude Go SDK, so that Claude's response follows the supplied JSON schema. It takes a context and an `anthropic.MessageNewParams` value, on a client made by `anthropic.NewClient()`. The params carry the model, token limit, messages and output config.

```go
client := anthropic.NewClient()

message, _ := client.Messages.New(context.TODO(), anthropic.MessageNewParams{
	Model:     anthropic.ModelClaudeOpus5_6,
	MaxTokens: 1024,
	Messages: []anthropic.MessageParam{
		anthropic.NewUserMessage(anthropic.NewTextBlock("Extract the sender: John Smith (john@example.com)")),
	},
	OutputConfig: anthropic.OutputConfigParam{
		Format: anthropic.JSONOutputFormatParam{
			Schema: map[string]any{
				"type":                 "object",
				"properties":           map[string]any{"name": map[string]string{"type": "string"}},
				"required":             []string{"name"},
				"additionalProperties": false,
			},
		},
	},
})
```